Lena, an observability engineer, can see timings in her Claude Code traces but none of the text exchanged with the model. She wants that text while investigating one odd session.

Claude Code's OpenTelemetry traces (beta) have content-bearing attributes for this: `new_context`, `system_reminders`, `system_prompt_preview`, `user_system_prompt`, `tool_input` and `response.model_output`. None is emitted unless detailed beta tracing is active, meaning `ENABLE_BETA_TRACING_DETAILED=1` plus `BETA_TRACING_ENDPOINT`, and an allowlisted organization for interactive CLI sessions.

Each attribute also has its own gate. `tool_input` needs `OTEL_LOG_TOOL_DETAILS`, `new_context` on the `claude_code.tool` span needs `OTEL_LOG_TOOL_CONTENT`, and the rest need `OTEL_LOG_USER_PROMPTS`.

Two limits matter to Lena. These attributes sit outside the stable span schema, and any value over the content limit, 60 KB by default, is truncated. Detailed tracing produces a high export volume and is for debugging, not production.